**`agent`, `environment_id` and `vault_ids` in a multiagent session request**

These three arguments start a multiagent session in Claude Managed Agents (beta) from the Python SDK. `agent` names the lead agent, `environment_id` names the environment, and `vault_ids` is added when MCP servers need credentials:

```python
session = client.beta.sessions.create(
    agent=lead_agent.id,
    environment_id=environment.id,
    vault_ids=[vault.id],
)
```

From there the lead delegates as needed to the agents in its `subagents.predefined_agents` list. It can also hand work to inline agents, which are unsaved agents it defines while delegating, unless they are turned off. That list belongs to the `multiagent_20261001` type, unavailable on Amazon Bedrock.